Signing off on a whole batch of public review replies at once, eight for instance, is how a mistaken one ends up posted. To guard against that, Claude asks the business owner for a separate approval on every drafted response instead of collecting a single yes for the group. The one-at-a-time rule is part of the approval flow in review-reputation, a skill in Anthropic's Small Business plugin from the anthropics/knowledge-work-plugins repository.